The `"between_tools"` thinking type turns off up-front thinking on the Claude API:

```
thinking: {type: "between_tools"}
```

Whether a model accepts it shows in `thinking.types.between_tools.supported` from the Models API. `false` means a 400 error for that setting, while Claude Sonnet 5.5 reports `true`. A `true` report still leaves room for rejection on other grounds, for example an effort level that the model doesn't allow together with `"between_tools"`.